Halima's climbing-gym app suggests training plans using Claude Sonnet 5.5. Her co-founder, curious about the model under the hood, wants to read how it was tested for safety and what was decided before it was put into use. Halima's first attempt was to paste together a few forum comments, which satisfied neither of them.

Anthropic publishes a document for this purpose, called a system card. The one for Claude Sonnet 5.5 covers two things: the model's safety evaluations and the deployment decisions made about it. Both of the co-founder's questions are therefore answered in a single place:

https://www.anthropic.com/document/claude-sonnet-5-5-system-card

The address is on anthropic.com, not platform.claude.com, and this card is specific to Claude Sonnet 5.5. It is also a different thing from the similarly named system prompt, which is what the model uses on claude.ai and the Claude apps.